**Error code reference: `tag_value_archived` (`400`)**

The code `tag_value_archived` concerns tag keys that take any value. Such a key can still keep a list, and the Claude Admin API's project tags endpoints (beta) return this error when the value you sent is archived on that list. Use another value. It differs from `tag_value_not_on_list`, which applies to keys that take only listed values and covers any value that isn't active there.